Someone buys a laptop at checkout, and a Claude-based system answers with "Approved" or "declined". Making the purchase was the buyer's only action, and just two outcomes were possible. Both the instructions and the output are limited here, a combined reason that only one of Claude Platform's typical non-promptable examples carries. That example is the fraud check. Non-promptable is one of two classifications, alongside promptable, and the choice between them rests on what end customers can do.